Two config files at a video-streaming startup describe the same Claude organization differently. The older one, written for another Anthropic integration, has an ID starting with `org_`. The newer one has a plain UUID. A developer building an activity viewer wonders which to trust.

Both forms are in use. Most other Anthropic APIs use the `org_`-prefixed form, while the Compliance API treats the bare `uuid` from List organizations as the canonical identifier for downstream lookups.

For filtering, the viewer can use either. The Compliance API's `organization_ids[]` filter accepts the `uuid` or the `org_`-prefixed form on the Activity Feed, on chat and message retrieval, and on the remote session list. The local session list has no organization filter at all. For the `{org_uuid}` path parameter on per-organization directory endpoints, such as List organization users, supply the `uuid` value.